Chris Clark, COO of OpenRouter, commented on structured outputs in Anthropic's November 14, 2025 announcement of the Claude Developer Platform feature. Clark said: "Structured outputs have become a really valuable part of the agentic AI stack. Agents constantly ingest and produce structured data, so Anthropic’s structured outputs close a real gap for developers. Agent workflows run reliably, every time, and teams can focus on their customers rather than debugging tool calls."